Zoom's GraphQL API, an alternative query API in beta, is served at `/v3/graphql` and not under `/v2/`. The Zoom plugin's `build-zoom-rest-api-app` skill in `anthropics/knowledge-work-plugins` describes it as a single endpoint that uses cursor-based pagination. Rate limits on this API apply per field, and each field counts as one REST equivalent.

```
/v3/graphql
```